New Claude models arrive with gains in safety and capability, and their launch is what leads Anthropic to retire older models on a regular basis. For a developer, the practical question is what to switch to when a model in use gets deprecated. Anthropic answers that in one place, pairing the full set of API deprecations with its recommended replacements. That place is the Model deprecations page, published at https://platform.claude.com/docs/en/about-claude/model-deprecations.